Every Monday, Priya from an engineering firm's IT desk posts the same company notice in the staff chat, and half the people who use Claude Desktop never see it. She would rather have the organization's message appear in the app itself.

Claude Desktop's managed configuration, the set of keys that an administrator deploys to users' machines, has a key for this. Version v1.7196.0, dated 2026-05-12, added `banner`, which sets the organization banner. It was the only key added in that release.

The type of `banner` is `object`, so Priya supplies a structured value and not a plain string or a true/false switch. `banner` is the MDM (device management) key name, the name used for plist or registry deployment. Because the key first shipped in v1.7196.0, she checks that her fleet runs that release or a later one.